Version numbers are part of the required names when Claude Desktop's remote server and Claude Code are preinstalled on a Linux SSH host. The downloaded `claude` file doesn't keep that name: it's installed as a file named for its Claude Code version, with no version folder around it. The remote server keeps the name `server`, and its parent folder carries the version, which the Claude Desktop release notes call the `SSH helper version`. The resulting paths are `/usr/libexec/claude-desktop-ssh/ccd-cli/<Claude Code version>` and `/usr/libexec/claude-desktop-ssh/srv/<SSH helper version>/server`.